**I rushed the setup interview for the ai-governance-legal plugin and some of my answers were rough. Am I stuck with that profile now?**

You aren't. The practice profile for the AI Governance plugin in Anthropic's claude-for-legal repository is not static, and it improves as you use the plugin. It lives here:

```
~/.claude/plugins/config/claude-for-legal/ai-governance-legal/CLAUDE.md
```

As you work, the plugin's skills tell you when an output relied on a default that you should tune. There are three ways to change the profile: re-run setup with `/ai-governance-legal:cold-start-interview`, edit the file directly, or tell a skill to record a new position. The configuration in that file also survives plugin updates.